The Claude Code team onboarded people much faster than it had a year earlier, Fiona Fung reported at Code w/ Claude SF 2026, and engineers shipped real code within their first week. She also said that, by default, every commit on the team was Claude-assisted. In her words: "I don't think I've seen a non-Claude-assisted commit in the last four months."